"API-enforced" is the label for the `#[Constrained]` arguments that the Claude PHP SDK leaves in the JSON schema it sends with a structured outputs request, one that asks Claude for a schema-conforming reply. There are five: `description`, `format`, `const`, `itemClass` and `minItems`. The last carries a limit, because only 0 or 1 is supported for `minItems`.

```php
#[Constrained(description: 'Organizer contact', format: 'email')]
public string $contact;
```

Both arguments in this attribute are sent in the schema.